**Profile-to-organization mapping**

The profile-to-organization mapping in Linked billing (beta, Claude API) records which user profile, the developer's record for a customer, stands for which Claude organization. Settle it before linking the first customer. The customer selects the organization while approving the app, so ask how their teams use Claude organizations.

| Customer's setup | Profiles |
| --- | --- |
| Several teams share one organization | One for all of the teams |
| Each team has its own organization | One for each organization |